A Claude for Manufacturing skill may say the dashboard was updated only when the publish call returned a URL in that same run, per the plugin's `live-dashboard.md`. After a successful publish, "Updated the Operations Command Center" is allowed, because it is a statement about a call that ran. "The dashboard will update every morning" is not allowed, since nothing in Anthropic's plugin makes that happen.